# Questions and Answers: Planning Interactive Messages in Zoom Team Chat

The answers below reflect the API Selection Guide in the team-chat skill of the partner-built Zoom plugin, part of the anthropics/knowledge-work-plugins repository. The guide covers two APIs: the Team Chat API, whose messages appear from an authenticated user, and the Chatbot API, whose messages appear from a bot.

**Can a message sent through the Team Chat API include a button?**
No. Buttons, forms and dropdowns are interactive components, and the guide states that the Chatbot API alone supports them.

**Which requirement should be checked first?**
The guide's decision tree begins with rich interactive messages, and a need for them points directly to the Chatbot API. An approval message with Approve and Reject buttons is decided at this first question.

**What if messages are simple but the app must answer a slash command?**
The second question covers that case. When webhooks are needed, for slash commands or button clicks, the tree again selects the Chatbot API.

**When does the Team Chat API come out as the answer?**
It is chosen only at the third question, reached after a no to the first two. If messages should appear as the user, the tree selects the Team Chat API; otherwise it selects the Chatbot API.

**Once the Chatbot API is chosen, is Server-to-Server OAuth the right app type?**
It is not. The guide lists "I need to use Server-to-Server OAuth for bots" as a misconception. A chatbot needs a General App (OAuth), and the reason given is that Server-to-Server (S2S) apps don't support the Chatbot feature.